**Q: Claude in Chrome can read the page fine, but the actions it takes there aren't working properly. I run a lot of other extensions. Could that be related?**

It could be. Other extensions can interfere with webpage interaction, so disabling the ones that might get in the way is one of the standard fixes when Claude in Chrome's actions misbehave. Two more steps belong on the same checklist. Make sure you're running the latest version of Chrome, and update it if you aren't. Also try refreshing the page and starting the task over from the beginning.